**Q: I just cloned the Email Agent demo from Anthropic's claude-agent-sdk-demos repo. Where does it keep its subagents?**

They are in the `agent/.claude/agents` directory of the `email-agent` project. The demo's `CLAUDE.md`, the project file that holds instructions for Claude, gives the location in a single line:

```
- the subagents are in @agent/.claude/agents
```

Note the two levels in that path: the `.claude/agents` folder sits under `agent/`, so that is the place to look for the subagents. The Email Agent is a demonstration email client powered by Claude and the Claude Code SDK. Anthropic's README for the demo says it is intended for local development only and should not be deployed to production or used at scale.